**Q: We keep putting more money into one ad channel and each lead keeps getting pricier. I figure the growth-pulse skill would say to push the budget higher until it turns around, right?**

No, its guidance points the other way. The thresholds file of the growth-pulse skill, in Anthropic's small-business plugin, says that a rising cost per lead alongside rising spend means the channel is saturating, and that more budget will not fix it. The file adds that recommending more budget there is the most common way the pulse, the skill's report, gives bad advice. By default, the cost-per-lead trend is rated yellow when rising 0% to 25% and red when rising more than 25%.